**Skipping the activation email in automated Zoom provisioning**

With Zoom's standard `create` action, a new user receives an activation email and becomes active by clicking its link, so a script has to wait before scheduling that user's meeting. Automated systems can avoid this wait by creating the user already activated. For that reason, the partner-built Zoom plugin's user-and-meeting-creation guide advises that automated provisioning use the `autoCreate` action.